**Q: While connecting Zapier with the small-business plugin, the redirect page threw an error after I authorized. I assume the fix is to paste the callback URL into the chat so Claude can finish up?**

No, keep it out of the chat. The build-connector skill in Anthropic's small-business plugin tells Claude never to ask an owner to paste the callback URL or an authorization code into the conversation, because doing so puts a credential in the transcript, which the skill forbids. When the Zapier authorization redirect page errors out, the prescribed fix is for you to retry from the connector's own settings page.